A first-year associate at a wealth firm asks his mentor why anyone would spend time comparing a family's signed estate papers with their account records. The lawyer already drafted everything, so the job looks finished to him. The estate-and-tax-brief skill, part of Anthropic's Claude for Financial Advisors plugin, states its own reason for making the comparison. According to the skill, the mismatch between "what the documents say" and "what the accounts show" is where estate plans quietly fail, often unnoticed until it is too late to fix. The brief it prepares is built around that gap: it pulls the estate plan from the estate platform, cross-checks it against account titling and beneficiaries at the custodian and at portfolio and alternatives platforms, and presents the problems it finds to the advisor as prioritized flags.